Eligibility information on Claude Platform is organized per feature, so a developer looks up every feature separately and does not carry the answer for one over to another. The API and data retention documentation is where each feature's status is given. The two headings under which that eligibility is documented are HIPAA readiness and zero data retention, abbreviated ZDR.